`speed: "fast"` is the opt-in for fast mode, which gives supported Claude models up to 2.5x higher output tokens per second at premium pricing. With the Messages API, it goes on the request itself. With Managed Agents, it goes on the agent's model object. Microsoft Foundry is the exception: there you omit `speed` and send the request to a deployment of the fast mode model. This Python example uses the Messages API with Claude Opus 5.5:

```python
client = anthropic.Anthropic()

response = client.messages.create(
    model="claude-opus-5-5",
    max_tokens=1024,
    speed="fast",
    messages=[{"role": "user", "content": "Summarize this changelog"}],
)
```